**We've got a few apps hooked up to Ando and I'd love for their events to show up in one of our channels. Does the Ando plugin for Claude have anything for that?**

It does. The skill you want is `ando-alert-channel`, part of the Ando team messaging plugin on the Claude marketplace. It sets up alerts and event feeds from connected apps in an Ando channel, and it also refines ones that are already there. Three situations call for it: routing external events to a channel, adjusting filters and delivery, and troubleshooting an existing feed. Your request is the first of those. If you later want to change the filters, or the feed needs troubleshooting, the same skill covers that work.